**New to this. What client ID do I paste in when an MCP server in Claude Desktop on 3P uses the hosted OAuth mode?**

None. When a `managedMcpServers` entry has `oauth.mode` set to `hosted`, you should not set `oauth.clientId`. Claude.ai fills it in, and the value it supplies is the URL of Anthropic's hosted client-metadata document.

This mode appears in the in-app configuration window as **Anthropic-hosted client identity (requires Claude.ai sign-in)**. Your part is to write `"mode": "hosted"` and the required `oauth.authorizationServer` array. If you're converting an entry from Bring your own client, remove the old `clientId`.